A Python SPIFFE workload calling the Claude API can guarantee an unexpired JWT-SVID identity token at each exchange by giving the Anthropic SDK a function that fetches a fresh one. The SDK runs the function ahead of every exchange and uses the string it returns. That function goes into the `identity_token_provider` argument of `WorkloadIdentityCredentials`, imported from `anthropic`.

```python
import os
import anthropic
from anthropic import WorkloadIdentityCredentials
from spiffe import JwtSource

AUDIENCE = "https://api.anthropic.com"
jwt_source = JwtSource()


def fetch_jwt_svid() -> str:
    svid = jwt_source.fetch_svid(audience={AUDIENCE})
    return svid.token


credentials = WorkloadIdentityCredentials(
    identity_token_provider=fetch_jwt_svid,
    federation_rule_id=os.environ["ANTHROPIC_FEDERATION_RULE_ID"],
    organization_id=os.environ["ANTHROPIC_ORGANIZATION_ID"],
    service_account_id=os.environ["ANTHROPIC_SERVICE_ACCOUNT_ID"],
    workspace_id=os.environ.get("ANTHROPIC_WORKSPACE_ID"),
)
client = anthropic.Anthropic(credentials=credentials)
```